Claude Opus 4.1 (`claude-opus-4-1-20250805`) was announced as deprecated on June 5, 2026. The announcement scheduled its retirement on the Claude API for August 5, 2026, two months later. Anthropic's recommended migration target for applications that call Claude Opus 4.1 is Claude Opus 4.8, whose model ID is `claude-opus-4-8`.